Capacity planning for a home-renovation quoting tool starts from a guess: moving its coding agent from Claude Sonnet 5.5 up to Claude Opus 5.5 will push token volume higher. That depends on effort, the per-request setting that trades cost for intelligence. On Anthropic's 478-problem SWE-bench Pro subset, Claude Opus 5.5 at `low` did less work per task than Claude Sonnet 5.5 at its default, `high`. It produced a little over half the output tokens and a little over a third of the cache reads, which are reused prompt tokens billed through prompt caching. At its own default, `medium`, Claude Opus 5.5 did slightly more work than Claude Sonnet 5.5. The planner should record token use for each pairing of model and effort, include Claude Opus 5.5 at `low`, and compare cost per completed task.